Yuki, a build engineer, keeps typing reminders to Claude Code about steps she wants to happen at particular moments in a session. She suspects there is a way to tie automation to those moments, and she wants to know which names to look up first.

The feature is hooks, which are built around lifecycle events in Claude Code. The Claude Code team's power user quick reference singles out four key events: `PostToolUse`, `Stop`, `PostCompact` and `PermissionRequest`. Those four names are a practical starting list for Yuki, and the hooks reference at code.claude.com/docs/en/hooks covers the details. If she later wants to distribute her work, plugins can bundle custom hooks together with skills, agents, MCPs and LSPs. Claude Code ships frequently, so she should verify version-specific details against code.claude.com/docs before circulating instructions internally.